Priyanka, a test engineer, has the original Python TOML library checked out on her laptop and a compiled TypeScript version beside it. She would like the comparison scripts she found in the Claude Code Migration Kit to look at her two copies, and she can't see where to tell them the locations.

Those scripts are the parity harness from run1-toml, the kit's first dogfood run, which migrated toml 0.10.2. The harness consists of `py_side.py` and `node_side.mjs`. Because the toml package was never vendored into the kit, she points the harness at a local clone with two settings:

```
TOML_SRC=<Python source checkout>
TOML_TS_DIST=<built TypeScript dist>
```

`TOML_SRC` takes the Python source checkout and `TOML_TS_DIST` takes the built TypeScript dist. The files in `examples/run1-toml` remain preserved run artifacts, not runnable demos.